**How to track participants and clean up after them in the Zoom Video SDK for Web**

These steps draw on the event-handling guide in the partner-built Zoom plugin in Anthropic's knowledge-work-plugins repository. In the code, `client` emits events and `stream` attaches and detaches video.

1. Subscribe to the three participant events. A join triggers `user-added`, a departure triggers `user-removed`, and a change in a participant's properties triggers `user-updated`.

2. Render other people's video from `peer-video-state-change`. It fires when a remote participant starts or stops video and does not apply to the local user's own video.

```javascript
client.on('peer-video-state-change', async (payload) => {
  const { action, userId } = payload;
  if (action === 'Start') {
    const element = await stream.attachVideo(userId, VideoQuality.Video_360P);
    document.getElementById(`video-${userId}`)?.appendChild(element);
  } else if (action === 'Stop') {
    await stream.detachVideo(userId);
  }
});
```

3. Detach video when someone leaves. The guide says to clean up on `user-removed` by detaching the departing person's video. A named function makes the listener removable later.

```javascript
function handleUserRemoved(payload) {
  payload.forEach(user => {
    stream.detachVideo(user.userId).catch(() => {});
  });
}
client.on('user-removed', handleUserRemoved);
```

4. Remove the listeners themselves once they are no longer needed. The client's `off()` method takes the event name and the handler function, and the guide recommends it to prevent memory leaks.

```javascript
client.off('user-removed', handleUserRemoved);
```

Steps 3 and 4 are two separate kinds of cleanup. Detaching releases the video of one participant who has gone, while `off()` unregisters the application's own callback.